**Decision guide: producing marketing reports with Claude**

The right Claude feature for a report depends on where the data lives and how often the report is due.

**Which tools should be connected?** A connector gives Claude access to a tool your team already uses. Add HubSpot and Amplitude first, then Google Drive.

| You need | Connector |
|---|---|
| Email results and campaign data | HubSpot |
| Sign-ups and product numbers | Amplitude |
| Past launch decks, published posts, metric definitions | Google Drive |
| Designs and templates kept in Canva | Canva |

**Do you want a ready-made report format?** Add Claude's Marketing plugin and use its /performance-report skill, which builds a marketing performance report with key metrics, trend analysis, wins and misses, and prioritized recommendations. Its companion /brand-review serves a different need: checking content against your brand voice, style guide and messaging pillars.

**Does the report repeat?** A weekly channel readout or a monthly campaign report has two routes. You can save it as a skill, which is a set of steps written down for Claude, or you can run it on a schedule so that it is ready on time, such as a Monday readout.

**Will Claude ask before it changes something?** That depends on your permission setting. Claude may request approval before an action such as saving a draft or changing a record in a connected tool. A scheduled task has an approval mode of its own, and a new task may be set to act without asking. If you choose the schedule, open the task after creating it and check its mode.